A design agency linked Claude to its Notion workspace for meeting preparation. Now the research lead and an engineer want help with their own, quite different jobs, and the office manager wonders whether each job requires another link to the same workspace.

The existing link can serve them all. It is a Model Context Protocol (MCP) server, which gives Claude access to an external system, and several skills can be built on top of it. A skill is procedural knowledge that teaches Claude how to do something. Anthropic's December 19, 2025 article "Extending Claude's capabilities with skills and MCP servers" says a skill can enhance the value you get from a single MCP connection.

Notion demonstrates the pattern with separate skills for meeting prep, research, knowledge capture and spec-to-implementation. The agency can keep its one Notion MCP server and add a skill for each job.